The cookbook-audit skill, which reviews notebooks in the anthropics/claude-cookbooks repository, defines a good Anthropic Cookbook as one that does more than solve today's problem. In the skill's description, it also conveys the principles underlying the solution, so that users recognize when and how to adapt an approach. Users should come away able to make more informed decisions about AI system design, with judgement about model outputs and skills that transfer to future AI systems.